**Newbie question: the MCP tunnel upgrade commands contain things like `<chart-version>` and `<gateway-digest>`. Where do the real values come from?**

Copy them from the MCP tunnel releases page. For a Claude Enterprise tunnel you need four values: the chart version, plus digests for the Helm chart, `tunnel-gateway` and `tunnel-client`. Each digest begins with `sha256:`. Put those values in place of the placeholders in every upgrade command, both during verification and in the later steps.

Don't look them up in the registry. Older signed releases also pass the signature check, so a digest taken from the registry could verify cleanly and still belong to a release you didn't intend to deploy.